The team behind a code-review bot likes to adopt new Claude API features on the day Anthropic ships them. Their company is consolidating on AWS access control and billing, and the lead developer fears that moving will mean waiting for each feature to be carried over later.

Claude Platform on AWS addresses that worry. It is the Claude Developer Platform reached through AWS infrastructure, and Anthropic operates it. Because the operator is Anthropic, the API surface matches the first-party Claude API (the one Anthropic serves directly) with same-day parity. The bot's developers can plan on the same API surface on the same day.

The match has some per-feature exceptions, so the team should confirm that each particular feature the bot depends on is available on Claude Platform on AWS. Amazon Bedrock is a different service: AWS runs it, and its release schedules vary.